**Which npm package do I need for Claude Managed Agents in TypeScript? Is there a separate one?**

Use the regular Anthropic TypeScript SDK. Install it with:

```bash
npm install @anthropic-ai/sdk
```

Then import the default export and construct a client:

```typescript
import Anthropic from "@anthropic-ai/sdk";

const client = new Anthropic();
```

The Managed Agents methods sit under the `beta` namespace of that client. The three you will meet first are `client.beta.environments.create` for making an environment, `client.beta.agents.create` for defining an agent, and `client.beta.sessions.create` for starting a session that references both. If you were searching for these methods at the top level of the client, add `.beta` to the path.